A short briefing is the right result for a newly opened litigation matter with little history, and Claude is told not to lengthen it with padding. The same guidance asks for known facts to be stated and unknowns to be flagged, on the ground that a briefing is not marketing. These are the tone instructions of the `matter-briefing` skill, found in the litigation-legal plugin of Anthropic's claude-for-legal repository.